# Questions and Answers on Keeping Pitch Deck Numbers Comparable

The answers below come from the content mapping reference (`slide-templates.md`) of the pitch-deck skill, which is part of the Pitch Agent plugin in Anthropic's `anthropics/financial-services` repository.

**Can a competitor be dropped from a competitive landscape slide?**
The reference says to ensure that all competitors from the source data are included. It also asks that feature comparisons use consistent criteria and that ✓/× usage be consistent and accurate.

**May competitors' financial figures come from different periods?**
They should come from comparable periods, and one verification question asks whether they are from the same time period.

**Is Net Revenue interchangeable with Revenue on a financial summary slide?**
No. Metric definitions must match the source documents, and the reference names Revenue versus Net Revenue and EBITDA versus Adjusted EBITDA as its examples. Growth rates on that slide should be calculated consistently and should match the source documents or a manual calculation.

**Is it enough to copy valuation multiples onto a transaction comparables slide?**
Multiples such as EV/Revenue and EV/EBITDA should be calculated from the transaction data, not just copied. The formula to check is EV ÷ metric, with EV standing for enterprise value.

**Which deals count toward the summary statistics?**
All of the transactions in the table count.

**How is the subject company's implied valuation produced and presented?**
The transaction multiples are applied to the subject company's metrics, and the result should be clearly labeled as illustrative.